An IT administrator has a long list of company hints for Claude Code's spinner line and would rather maintain them in their own file than inside the settings.

The `tipsFile` field of `spinnerTipsOverride` (Claude Code v2.1.247 or later) points to such a file. It takes an absolute or `~/` path to a local JSON file of up to 256 KB, holding either an array of tip entries or an object with a `tips` array.

```json
{
  "spinnerTipsOverride": {
    "tipsFile": "~/team-tips.json"
  }
}
```

Claude Code reads the file once per process, so edits load at the next start. The field cannot be set through server-managed settings: there the administrator deploys inline `tips`, or else deploys the path in an on-disk `managed-settings.json`. User settings and the `--settings` flag also honor it, while project and local settings do not.